# Worked example: identifying grantees in Claude Compliance API role assignments

An admin wants to see who was given access to a skill and who later lost it. In the Claude Compliance API feed (`GET /v1/compliance/activities`), `role_assignment_granted` records a role on a resource being granted, and `role_assignment_revoked` records one being taken back. Two shortened entries follow, with placeholder IDs in angle brackets.

```json
{
  "type": "role_assignment_granted",
  "resource_type": "skill",
  "resource_id": "<skill id>",
  "role": "skill:viewer",
  "target_type": "group",
  "target_id": "<group id>",
  "target_email": null
}
```

```json
{
  "type": "role_assignment_revoked",
  "resource_type": "skill",
  "resource_id": "<skill id>",
  "role": "skill:viewer",
  "target_type": "account",
  "target_id": "<user id>",
  "target_email": "sam@example.com"
}
```

The first entry gives `skill:viewer` to a group. Since `target_type` is "group", `target_id` is a group ID, and no address appears, because `target_email` is absent or null for groups and for organization members.

The second entry removes the same role from an "account", which means an account outside the organization. Its `target_id` is a user ID, just as it would be for an "organization_member", but outside accounts also come with `target_email`.

Two further kinds of grantee can turn up. With "organization", the grant is organization-wide and `target_id` is the organization ID. With "email", the grantee is an invitee identified by email address: `target_email` holds the address, and an invitee known only by address has an opaque "email:" key as `target_id`.

All six fields shown after `type` are optional and nullable on both activity types. The listed values are examples rather than a closed set: `resource_type` can also be "chat_project" or "plugin", and `role` can also be "plugin:viewer".